**Available versus connected: connector checks in the privacy-legal plugin**

The privacy-legal plugin, part of Anthropic's claude-for-legal GitHub repository, is set up through a skill named cold-start-interview. Early in that setup, the skill looks at three kinds of integration: document storage (Google Drive, SharePoint), Slack, and scheduled-tasks. It tells the user that none of the three is required. Core features work with file access alone, and a feature whose connector is missing falls back to a manual step rather than failing silently.

The check rests on a distinction between two states of a connector. A connector listed in `.mcp.json`, the file that declares MCP (Model Context Protocol) connectors, is only *available*. A connector that actually responds is *connected*. The skill says that confusing these two states destroys trust. It therefore instructs Claude to test a connector where possible by calling a simple MCP tool, such as a list or a search, and to award a ✓ only when that call succeeds. Configuration alone never earns a ✓.

Findings are reported with three markers, in this form:

```
- ✓ [Integration] — connected (tested)
- ⚪ [Integration] — configured but not verified. Open your MCP settings to confirm.
- ✗ [Integration] — not found. [Feature] will fall back to [manual alternative]. [How to connect.]
```

The ⚪ marker covers the case where there is no way to probe the connector, so the user is sent to the MCP settings to confirm it. The ✗ marker names the manual fallback and explains how to connect. Anyone who adds a connector after setup can run `/privacy-legal:cold-start-interview --check-integrations` to have the check repeated.